# Briefing: Five Ways a Cash Flow Snapshot Can Go Wrong

The cash-flow-snapshot skill belongs to Anthropic's Small Business plugin, published in the GitHub repository anthropics/knowledge-work-plugins. Its reference file, gotchas.md, records five known edge cases and connector failure modes. AR below means accounts receivable (money customers owe the business), and AP means accounts payable (bills the business owes).

**1. Invoices already collected.** According to gotchas.md, QuickBooks sometimes shows invoices with a USD 0 balance in its AR aging exports. Counting these fully paid invoices inflates the projection of cash inflows.

**2. Varying PayPal settlement lag.** The file calls it a mistake to assume that every PayPal receipt settles in 1–2 business days. PayPal holds funds differently for disputes, new sellers and high-value transactions, so a flat assumption makes inflow timing overconfident.

**3. Inconsistent CSV column names.** QuickBooks CSV exports use "Transaction Date", "Amount" and "Transaction Type", while Wave uses "Date", "Amount" and "Account Type". The file warns that a parser requiring exact names such as "Date", "Amount", "Type" fails silently.

**4. Fixed costs hidden in one-off AP entries.** Pulling only the line items labeled "recurring" in QuickBooks misses fixed costs, because many small and medium businesses don't tag them consistently. Rent, for instance, may appear as a one-off vendor bill each month.

**5. A confidence band formula that breaks at zero lag.** Dividing the standard deviation by a mean payment lag of 0 gives a divide-by-zero error or an infinite band.

The plugin's README states that it assists with small business workflows but does not provide financial, tax, legal or HR advice, and that the user (and, where appropriate, a qualified professional) should review all outputs before use.